A game studio is moving its asset pipeline to a new language, and the technical director, Rafael, has decided to change the architecture along the way. The rules are drafted and approved, and he expects them to be tested in the usual manner.

His project needs a substitution under the `code-migration` skill in Anthropic's Claude Code Migration Kit. Before running `prompts/03-stress-test.md`, the skill tells Claude to check the §0 posture in the rulebook, `migration/RULEBOOK.md`. If the migration is a redesign, the comparison that the skill calls the bakeoff is invalid. Claude substitutes adversarial design-doc review and tells the human why.

The kit defaults to structure-preserving migrations, which keep the same architecture and data structures in a new language. Its README warns that for a redesign, "parts of this kit change, and one part becomes invalid."